**A mistyped key at setup**

While setting up an agent to write product descriptions for a furniture store, a developer pastes her Claude API key and drops its last characters. Her self-hosted Claude Managed Agents server starts under Docker Compose, but its readiness check answers `not_ready`.

That answer contains individual checks, and the one to find has the state `failed`. For her it is `upstream`, which means that the Claude API rejected her Claude API key. A failed `database` check would point to the database login or connection instead.

She corrects `ANTHROPIC_API_KEY` in the stack's `.env` file. Then, in the terminal that she keeps for Compose commands, she runs:

```bash
docker compose up -d
```

If her shell also sets `ANTHROPIC_API_KEY`, Compose uses the shell's value, so she would run `unset ANTHROPIC_API_KEY` before that command.